**Highlight CSS in the document-critique template**

The document-critique template in Anthropic's playground plugin styles document lines with three CSS rules. `.doc-line.has-suggestion` gets a 3px solid left border in amber `#bf8700`, `.doc-line.approved` switches the border to green `#1a7f37`, and `.doc-line.rejected` uses red `#cf222e` with opacity 0.6. Each rule adds a background tint of its color at 0.08 alpha.

```css
.doc-line.has-suggestion {
  border-left: 3px solid #bf8700;  /* amber for pending */
  background: rgba(191, 135, 0, 0.08);
}

.doc-line.approved {
  border-left-color: #1a7f37;  /* green */
  background: rgba(26, 127, 55, 0.08);
}

.doc-line.rejected {
  border-left-color: #cf222e;  /* red */
  background: rgba(207, 34, 46, 0.08);
  opacity: 0.6;
}
```